An oversized asset is a common reason for a Canva job to fail, says the canva-creator skill in Anthropic's small-business plugin, whose Canva Connect API reference puts the maximum upload size at 100 MB. Uploads run asynchronously and are polled like this:

```
GET /asset-uploads/{job_id}
```

To diagnose a failed asynchronous job, Claude is instructed to look at the field `job.error.message`. The reference files such failures under the error code `JOB_FAILED`.